**Pulling one specific day**

After a company-wide training session on March 12, 2026, Hana, a learning coordinator at an insurer, wants to see what each employee did with Claude on that day alone.

On the List User Activity endpoint of the Claude API, the optional `date` query parameter picks the single day to report. It takes a UTC date in YYYY-MM-DD format:

```
GET /v1/organizations/analytics/users?date=2026-03-12
```

Because the date is UTC, the reported day may not match Hana's local working hours. The earliest allowed value is 2026-01-01. The endpoint also has `starting_date`, which begins a date range, but a request uses either `date` or `starting_date`, never both. Access requires a Claude Enterprise plan and an API key with the `read:analytics` scope.